**How long a prefix check failure lasts**

A prefix check failure persists as long as its cause does. The Claude API compares each thinking block from a model with preserved thinking, such as Claude Mythos 5.2, against the `system`, `tools`, and earlier messages recorded when it was produced. While the change stays in place, the block is invalid on every later request that sends it. The beta setting `thinking.block_binding.prefix_mismatch_behavior` (header `thinking-binding-controls-2026-08-01`) doesn't alter this: its value acts on one request and isn't remembered for the next.